**How do I get all the roles for one of our organizations through the Claude Compliance API?**

Call the List Compliance Roles endpoint. It is a GET request, and the organization goes in the path:

```
GET /v1/compliance/organizations/{org_uuid}/roles
```

Replace `{org_uuid}` with the identifier of the organization whose roles you want listed. The endpoint works on one organization per request, since the path holds a single `org_uuid`. If you later need only one role, the Claude Compliance API has a separate endpoint, Get Compliance Role, that adds a `role_id` segment to the end of this same path.